**Q: A remote participant just started sharing. What calls actually get their screen into my window with the Zoom Video SDK on Windows?**

On `ZoomVideoSDKShareStatus_Start` for a remote user, the `ScreenShareManager` example in the partner-built Zoom plugin (Anthropic's knowledge-work-plugins repository) takes the canvas from the share action, the `IZoomVideoSDKShareAction*` that the callback delivered, and subscribes it to the share window:

```cpp
IZoomVideoSDKCanvas* shareCanvas = action->getShareCanvas();
if (!shareCanvas) {
    return;
}

ZoomVideoSDKErrors ret = shareCanvas->subscribeWithView(
    mainShareWindow_,
    aspect
);

if (ret == ZoomVideoSDKErrors_Success) {
    ShareSubscription sub = {action, user, type, true};
    activeSubscriptions_.push_back(sub);
}
```

Here `mainShareWindow_` is the target `HWND`, and `aspect` is a `ZoomVideoSDKVideoAspect` chosen earlier by share type. The subscription goes into the tracking vector only when the call returns `ZoomVideoSDKErrors_Success`, so a failed attempt is never recorded.